**An agent needs a weather report that only your server can fetch**

When a Claude Managed Agents agent needs work done by your own code, such as fetching the weather for a city, the session announces the request with its inputs and your application, not Anthropic, performs it. You first check whether the call is permitted, then execute it and report the outcome. After every blocking call has been resolved, the session resumes; with async tools it can stay `running` in the meantime. The request event is `agent.custom_tool_use`, its verdict field is `evaluated_permission`, and your answer is `user.custom_tool_result`. This mechanism is called a custom tool.